Staff at a ferry operator open plugins from tiles on an internal launcher page. Some tiles now lead nowhere, although the page removes a tile whenever `claude_plugin_deleted` arrives on the Compliance API Activity Feed.

That event fires only when a plugin is deleted on its own, through the Plugins API or in claude.ai. No per-plugin event appears when a Git synchronization removes a plugin, when its marketplace is deleted (one `marketplace_deleted` event), or when a member's account or the organization is deleted. The Plugins API, available to Claude Enterprise organizations only, does not report deletions either: the plugin is simply missing from the next list.

The launcher should re-list the whole inventory on a schedule with `GET /v1/organizations/plugins`, pass each `next_page` back as `page` until it is `null`, and drop tiles whose plugin no longer appears.